A two-person startup is building an agent that works in each customer's GitHub repos. Neither founder wants to operate a secret store, and they need to know which customer the agent acted for on any given run.

Claude Managed Agents provides Vaults, which handle credentials out of the box. Tokens for tools like MCPs (Model Context Protocol servers), CLIs, and GitHub repos live in a separate vault outside the sandbox where code executes, and a proxy fetches and decrypts them only on demand. The founders therefore don't need to run their own secret store, transmit tokens on every call, or lose track of which end user an agent acted on behalf of.

Two protections apply to the stored tokens: Vault credentials are protected with envelope encryption before storage, and retrieval requires a signed request token for verification.